**Q: Ops person here. In our self-hosted Claude Managed Agents sandbox, what is that memory directory really, and which component fills it?**

It is a downloaded copy. On self-hosted sandboxes the directory for a memory store (the beta feature that keeps text documents across sessions) isn't a live mount. Your environment worker pulls each attached store into the sandbox before the agent's tools run, then keeps the local copy in sync with the store.

Confirm your platform allows this combination before planning around it. On Claude Platform on AWS, sessions on self-hosted environments can't attach memory stores, and Claude Models on Google Cloud (Anthropic managed) doesn't support them for self-hosted sessions either.